Timing matters for a customer who holds an Amazon Bedrock private offer and wants discounts applied correctly on Anthropic's AWS Marketplace-billed platform. The step to take first is a conversation with an AWS or Anthropic account representative, ahead of any usage. The reason is a rule of Claude Platform on AWS: usage that happens before the private offer is accepted cannot receive the discount after the fact.